The engineer behind a recipe-planning app tests Claude API requests with `curl`. His prompts live in text files, and each test means pasting one into a JSON string, escaping every quote and newline, and hunting for the comma he dropped.

With the Anthropic CLI, `ant`, he no longer writes JSON by hand. The tool assembles a request body in either of two ways: from typed flags on the command line, or from YAML supplied on stdin.

The pasting goes away too. Writing `@path`, an at sign followed by a file's path, inlines that file's contents into the request. It works in bodies sent on stdin and in structured flag values. A prompt saved at `prompts/planner.txt` is referenced as `@prompts/planner.txt`, so the long text stays in its own file and he edits it there.